**Q: The abstract categories aren't clicking for me. What do real requests look like for Zoom REST versus Zoom MCP versus both?**

The "APIs vs MCP Routing" guide in the partner-built Zoom plugin for Claude (Anthropic's `knowledge-work-plugins` repository) gives one sample request per route. The route names are skills in the plugin.

- "Create meetings nightly and sync metrics to BI" goes to `zoom-rest-api`.
- "Let my assistant search meeting content and fetch transcripts" goes to `zoom-mcp`.
- "Automate meeting lifecycle, then let agents answer questions from summaries" goes to `zoom-rest-api` plus `zoom-mcp`.

The first is a scheduled job, the second is an assistant using tools, and the third combines backend automation with agents, so it takes both skills.